**Exercise: one sublease sentence, three metrics**

Suppose a lawyer's reference summary of a sublease says, "Sublessee pays monthly rent on the first day." Claude, called through the Claude API, has produced two candidates under two different prompts:

- Candidate A: "Sublessee pays monthly rent."
- Candidate B: "The subtenant owes a payment at the start of every month."

*Question 1: Which metric is best placed to notice that A dropped the due date?*
ROUGE. It measures overlap between the generated summary and an expert-created reference, and it focuses primarily on recall, meaning how much of the reference reappears. That focus makes it useful for evaluating content coverage.

*Question 2: Which metric rewards A for reusing the lawyer's wording?*
BLEU. It was developed for machine translation and can be adapted to summarization. BLEU measures the precision of n-gram matches (runs of consecutive words) against reference summaries, so a higher score signals similar phrases and terminology.

*Question 3: Which metric can give B credit despite its different vocabulary?*
Contextual embedding similarity. Both the generated and reference summaries are turned into embeddings, which are vector representations, and their similarity is calculated, often with cosine similarity. A higher score indicates that the meaning and context of the reference were captured even where the exact wording differs.

*Question 4: Where do these numbers fit in deciding whether a prompt is ready?*
They belong in an empirical evaluation built on success criteria that you define. Prompts often need testing and optimization before production, and readiness is judged through a systematic process that combines quantitative and qualitative methods. Besides the three metrics above, the candidates are LLM-based grading and human evaluation. The results guide how you revise the prompt.